**Design note: moving workloads from one federation issuer to another**

Our workloads are moving to a new OIDC identity provider, and the old provider's federation issuer in the Claude API should end up archived. A federation issuer is the registered record of an external provider the organization trusts, and federation rules reference it. Two constraints shape the plan.

First, a federation rule's issuer cannot be changed, which rules out editing the existing rules to point at the new provider. The options are to archive the rules or to recreate them against another issuer. Our workloads continue to run, so we recreate each rule against the new issuer and archive the old ones. No live rule may still reference the old issuer at archive time, or the request is rejected with HTTP 400.

Second, the `issuer_url` on the new issuer must be an exact match for the `iss` claim in the JWTs that the new provider issues. We compare the two strings character by character before recreating any rule.

The final step calls `POST /v1/organizations/federation_issuers/{federation_issuer_id}/archive` for the old issuer, with an `org:admin` OAuth access token and not an Admin API key. We save the returned `FederationIssuer` object with the migration notes. In an example response its `type` is `"federation_issuer"` and its `id` starts with `fdis_`, alongside `name`, `issuer_url`, `archived_at`, `archived_by_actor_id`, `created_at`, `created_by_actor_id`, `updated_at`, `updated_by_actor_id`, `check_jti`, `jwks`, `jwks_polling_disabled_at`, `max_jwt_lifetime_seconds` and `poll_status`.